**How does my hook know which folder Claude just left?**

*I'm writing a Claude Code hook that runs when Claude does a `cd`. Do I need to store the previous directory myself?*

No. The CwdChanged event fires when a shell command in the main conversation changes the working directory, and its input carries both locations. Besides the common input fields that every hook gets, a CwdChanged hook receives `old_cwd`, the directory before the change, and `new_cwd`, the directory after it. A command hook reads this JSON on stdin:

```json
{
  "session_id": "abc123",
  "transcript_path": "/Users/.../.claude/projects/.../transcript.jsonl",
  "cwd": "/Users/my-project/src",
  "hook_event_name": "CwdChanged",
  "old_cwd": "/Users/my-project",
  "new_cwd": "/Users/my-project/src"
}
```

Here Claude moved from `/Users/my-project` into its `src` subfolder.